# The Investment Banking Plugin: Scope and Structure

Anthropic's GitHub repository anthropics/financial-services includes vertical plugins, which bundle skills, slash commands and data connectors by financial-services vertical. The Investment Banking Plugin is one of them and sits at `plugins/vertical-plugins/investment-banking`. It supplies investment banking productivity tools for four kinds of work: equity research, valuation, presentations and deal materials.

Its features divide into three groups. Deal Materials covers CIMs (Confidential Information Memorandums), teasers, process letters and buyer lists. Presentations covers strip profiles, which are information-dense company profiles for pitch books, along with pitch decks that use branded templates. Transaction Support covers merger models, deal tracking and data packs.

The same three headings organize the plugin's nine skills. Five fall under Deal Materials: cim-builder, teaser, process-letter, buyer-list and datapack-builder. Presentations has two, strip-profile and pitch-deck, and Transaction Support has the remaining two, merger-model and deal-tracker. Data packs appear under Transaction Support in the feature list, while the datapack-builder skill is filed under Deal Materials.

Seven slash commands are available. Four take a company name: `/one-pager [company]`, `/cim [company]`, `/teaser [company]` and `/buyer-list [company]`. Two take a deal: `/merger-model [deal]` and `/process-letter [deal]`. The seventh, `/deal-tracker`, is typed alone.

The repository states that nothing in it is investment, legal, tax or accounting advice. Its agents draft analyst work product for review by a qualified professional, and every output is staged for human sign-off.